**When an advisor call fails**

A handler for advisor tool failures in the beta Claude Messages API has seven codes to cover: `model_not_found`, `prompt_too_long`, `overloaded`, `unavailable`, `too_many_requests`, `max_uses_exceeded` and `execution_time_exceeded`. One of them arrives as the `error_code` value in place of an advisor result. The object that holds the code has the type `advisor_tool_result_error` and sits in the `content` field of an `advisor_tool_result` block.